An engineer at a museum wants a bot that feeds its own narration and footage into virtual tours. She has the C++ headers unpacked and is trying to work out which ones deal with sending sound and pictures.

The Zoom plugin's `video-sdk/linux` skill, found in Anthropic's knowledge-work-plugins repository, lays out the Zoom Video SDK for Linux headers under `include/zoom_video_sdk/`. At the top level are `zoom_video_sdk_api.h`, `zoom_video_sdk_interface.h`, `zoom_video_sdk_delegate_interface.h` and `zoom_video_sdk_def.h`. Feature-specific interfaces sit one level down, in a `helpers/` folder.

Two files in `helpers/` answer her question. `zoom_video_sdk_audio_send_rawdata_interface.h` is the one for virtual audio, and `zoom_video_sdk_video_source_helper_interface.h` is the one for video injection, meaning custom video sent into a session. The same folder also holds `zoom_video_sdk_audio_helper_interface.h`, `zoom_video_sdk_video_helper_interface.h` and `zoom_video_sdk_user_helper_interface.h`.